**`claude -p`**

The `-p` flag makes Claude Code run a prompt once and then exit:

```bash
claude -p "prompt"
```

Because the command ends by itself after that single run, it fits into automation. This is how Claude Code gets used in CI jobs, in git hooks, and in shell loops that call it repeatedly. In a script you'll almost always combine it with a few more flags, such as `--allowedTools` or `--output-format json`.